**Context use climbed after the browser became always-on**

Lena writes backend services and opens a web page with Claude Code perhaps twice a week. After she set the browser to connect automatically, she noticed that her sessions consumed more context, even on days of pure database work.

The cause is the **Enabled by default** setting of Claude Code's Chrome integration. While it is on, the browser tools and their instructions stay loaded, which increases context usage.

Lena can turn the setting off through `/chrome`. The CLI and VS Code share the setting, so one change covers both. She then connects only when a task needs the browser. In the CLI, she starts the session with the flag:

```bash
claude --chrome
```

In the VS Code extension, she types `@browser` in the prompt box instead.